**Q: I spend most of my day in the terminal and keep switching windows to deal with tickets. If I add the Linear plugin to Claude Code, I can handle that Linear work without leaving the terminal, right?**

Yes, for the tasks the plugin covers. According to its listing in the Claude plugin marketplace, the Linear plugin lets you create and manage issues, update statuses, search across your Linear workspaces and keep your development workflow in sync, "all without leaving your terminal." The listing's summary also names managing projects among its capabilities. The plugin does this by connecting Claude Code to Linear's issue tracking platform, so you ask Claude for the change or the search that you want.